**Personal data in Anthropic's training material: what rights exist, and where are the details?**

Laws like the GDPR and UK GDPR give individuals certain rights over their personal data. Examples include the right to object to the processing of that data and the right to request that it be erased or corrected. Anthropic's Non-User Privacy Policy is the place to go for more detail. Bear in mind that these rights are not absolute: Anthropic may decline a request when it has a lawful reason, such as a public interest in the information staying available. Anthropic lays this out in its privacy guidance for consumer products such as Claude Free, Pro and Max.